An independent bookstore's special-order tools are ready, and the developer wants agents to learn which login server issues tokens for them. So far he has written that only in a README.

For agents in self-hosted Claude Managed Agents that get tokens through workload authorization grants (JWTs that the deployment signs and trades for access tokens), the MCP server hosting the tools publishes RFC 9728 metadata. It must be served at the well-known address, and also at any `resource_metadata` address that the server gives in its `401` responses. Neither address may redirect.

Two fields need exact values. `resource` is the URL that agents call, and `authorization_servers` includes the authorization server's exact issuer URL:

```json
{
  "resource": "https://orders.bookshop.example/mcp",
  "authorization_servers": ["https://login.bookshop.example"]
}
```